City residents ask a municipal-services chatbot about potholes, permits, parking and trash pickup. The remote service behind it offers a very long list of actions, and the developer does not want Claude handed a description of each one before it has read a simple question about recycling day.

The fitting option is `defer_loading`, a boolean in the MCP connector, the beta Messages API feature for remote Model Context Protocol (MCP) servers. Its default is `false`. When it is `true` for a tool, that tool's description is not sent to the model initially. The setting is used with the tool search tool, which searches across large tool sets.

```json
{
  "type": "mcp_toolset",
  "mcp_server_name": "city-services-mcp",
  "default_config": {"defer_loading": true}
}
```

Placed in `default_config`, the flag covers the whole toolset, while a `configs` entry sets it for a single tool. It is separate from `enabled`, and these tools all stay enabled.